Before his team adds any third-party extension to Claude, Tomasz, an engineering manager at a logistics firm, wants to know whether anyone has confirmed who published it. A developer has asked to use DevExpress Blazor Components, a plugin in the Claude marketplace with skills for DevExpress Blazor controls such as Grid, charts and Pivot Table. Tomasz checks the developer tier field on the plugin's listing and sees that it reads Verified. The listing explains the label: "Verified plugins come from developers whose identity Anthropic has verified." So the tier tells him that Anthropic has confirmed the identity of the developer behind DevExpress Blazor Components. He records that answer, along with the plugin's categories, Engineering and Code, in his notes.